A developer writing a small HTTP client for a game-dialogue generator gets a 404 when she tries to follow one helper agent. She built the URL by copying the ending of the session's stream address.

In Claude Managed Agents (beta), the two stream paths end differently. The `/events/stream` suffix exists only at the session level, and no `/threads/{thread_id}/events/stream` endpoint exists. A session thread's stream, which carries the events of one thread in a multiagent session, ends in `/threads/{thread_id}/stream`.

```text
Session: GET /v1/sessions/{session_id}/events/stream
Thread:  GET /v1/sessions/{session_id}/threads/{thread_id}/stream
```

Removing `/events` from her thread URL fixes the path. If the 404 persists, an ID is wrong or the request has no managed-agents beta header at all. The thread endpoints are beta-gated and do not exist without that header, whose value is `managed-agents-2026-04-01`.